**Spotting badly formatted tool results in a Claude API conversation**

Hand-written tool loops have formatting rules to satisfy: every `tool_use` block from Claude needs a `tool_result`, the results belong in the next user message, and they precede any text there. When a request comes back with an error about unanswered tool calls, these are the points to review in the message history. The wording to recognize is "tool_use ids were found without tool_result blocks immediately after".